Hebbia was building an AI knowledge worker for leading financial and legal services firms when Anthropic featured it in the May 30, 2024 tool use announcement. The company used Claude 3 Haiku to help power several complex, multi-step customer workflows. Product Manager Divya Mehta said Hebbia used the model for generating live suggestions, automating prompt writing, and extracting key metadata from long documents.